**Do I add a service account to a workspace through `workspaces.members.add` in the Anthropic TypeScript SDK, like I do for users?**

No, service accounts have a workspace resource of their own: the beta `client.beta.organization.workspaces.serviceAccounts`, on your Anthropic SDK `client`. Its `add` method puts a service account into a workspace, and its `list` method shows the service accounts that a workspace has.

```ts
// POST /v1/organizations/workspaces/{workspace_id}/service_accounts
client.beta.organization.workspaces.serviceAccounts.add(workspaceID, { ...params });

// GET /v1/organizations/workspaces/{workspace_id}/service_accounts
client.beta.organization.workspaces.serviceAccounts.list(workspaceID, { ...params });
```

Both methods take the workspace ID as their first argument and use the same path. A call to `add` returns `BetaServiceAccountWorkspaceMember`, and a call to `list` returns `BetaServiceAccountWorkspaceMembersPageCursor`.